**`betas=["advisor-tool-2026-03-01"]` in a Python request**

The `betas` argument of `client.beta.messages.create` in the Anthropic Python SDK carries the beta header for the advisor tool. Below, `claude-sonnet-5` is the executor that does the task, and `claude-opus-5-6` is the advisor it can consult. This advisor's advice comes back encrypted, readable by the executor but not by your application.

```python
import anthropic

response = anthropic.Anthropic().beta.messages.create(
    model="claude-sonnet-5",
    max_tokens=16000,
    betas=["advisor-tool-2026-03-01"],
    tools=[{"type": "advisor_20260301", "name": "advisor", "model": "claude-opus-5-6"}],
    messages=[
        {"role": "user", "content": "Build a concurrent worker pool in Go with graceful shutdown."}
    ],
)
print(response)
```